**Q: My company has Claude Team. If I create a project, can all my coworkers see it?**

That depends on the visibility setting you pick. On Team and Enterprise plans, Claude asks you to choose between two options while you create the project.

"Keep it private" limits the project to you and the members you invite. Nobody else can view or use it. "Share with your broader organization" opens it up so that everyone in your organization can view and use the project. That second option comes with a condition: it applies only where administrators have enabled it.

A draft proposal that only two colleagues should work on fits "Keep it private," with those two invited. A style guide project meant for the whole company fits the organization-wide setting.